**Firewall and proxy rules for Claude Desktop web search**

Which hosts a perimeter firewall and proxy must permit for Claude Desktop on third-party (3P) depends on who runs the search. When the inference provider runs it, the inference endpoint is enough. When the built-in `websearch` server runs it, permit `api.tavily.com` for Tavily, `api.exa.ai` for Exa, `api.search.brave.com` for Brave, or the `customUrl` host for a self-run search server. Add `imgs.search.brave.com` if Brave image search is used. These hosts appear in the in-app configuration window under **Egress**.